**Q: My Claude API app needs several custom tools. Build them all up front, or one by one?**

One by one, beginning with the simplest. Claude Academy's "Building with the Claude API" course takes this approach in its reminder project, which needs three custom tools (capabilities the developer builds for Claude): get the current date time, add duration to date time, and set a reminder.

The reason for the order is that it lets you understand how tool calling works before you build more complex functionality. By the end of the project all three tools are in place, and Claude can combine them to handle a natural language request such as "remind me in a week," calculating the exact time and setting the reminder.